The prompt template for a finance dashboard's "explain this chart" button begins with instructions and tacks the chart on at the end. Its developer controls the order completely and would like the best arrangement.

Claude works best when images come before text, much as text prompts improve when long documents are placed ahead of the query. For a Claude API request to a vision model such as `claude-opus-5-6`, the developer puts the `image` content block first in the user message:

```python
"content": [
    {"type": "image",
     "source": {"type": "base64", "media_type": "image/png", "data": chart_data}},
    {"type": "text", "text": "Explain the trend in this chart."},
]
```

`chart_data` holds the base64-encoded chart. This ordering is a preference and not a requirement. Images placed after text, or mixed in between passages of text, still perform well, so a layout that truly needs text first can stay. When the use case allows either order, image-then-text is the one to pick.